**Q: Our OpenTelemetry collector is reachable by IP address on a custom port, and we pass a token in the query string. Can I register that URL as a Claude API telemetry destination?**

No, that URL breaks three rules. For the beta endpoint `POST /v1/organizations/telemetry_destinations`, `endpoint_url` is the base URL of your collector's OTLP/HTTP endpoint, for example `https://gateway.example.com`, and it has these requirements:

- The scheme is `https`.
- The host is a hostname, not an IP address.
- The port, if you give one, is 443.
- There is no query string, fragment, or username and password.
- The length is at most 2,048 characters.

Put the collector behind a hostname that serves `https` on port 443. Credentials can travel in the destination's `headers` parameter, which typically carries the collector's authentication header, such as `authorization`.